A language-learning app is adding three engineers to work on its Claude-powered tutor, whose requests go to `claude.googleapis.com`. The lead developer has been guessing which access to give each person. She also wants to know what kinds of activity logs exist.

That host identifies Claude Models on Google Cloud (Anthropic managed), the offering in which Anthropic operates the Claude API. It has a dedicated reference, titled IAM permissions for Claude Models on Google Cloud (Anthropic managed). There she can look up three things: permissions, roles and audit log types.

IAM roles are how access is granted. For this offering they are `roles/claude.admin`, `roles/claude.user` and `roles/claude.viewer`, so she checks them in the reference before assigning any. Claude Models on Google Cloud (Google managed) uses Agent Platform IAM roles instead, and access to each of the two offerings is granted separately.